**Is `IChatClient` support in the Anthropic C# SDK limited to the main client, or does the beta service get it too?**

Both can be used that way. The Anthropic C# SDK implements `IChatClient`, an interface from Microsoft's `Microsoft.Extensions.AI.Abstractions` library, and that implementation covers `AnthropicClient` as well as `Anthropic.Services.IBetaService`. The payoff is interoperability: other .NET libraries that integrate with those core abstractions can work with Claude through the interface.

For an `AnthropicClient`, the conversion is one call to `AsIChatClient`, which takes the ID of the model that the chat client will use:

```csharp
using Anthropic;
using Microsoft.Extensions.AI;

AnthropicClient client = new();

IChatClient chatClient = client.AsIChatClient("claude-opus-5-6");
```

Here `new()` configures the client from the `ANTHROPIC_API_KEY`, `ANTHROPIC_AUTH_TOKEN` and `ANTHROPIC_BASE_URL` environment variables.